**I'm new to this plugin. Say someone opened my emails months ago and has been silent ever since. How is lead-triage meant to score them, and what will it tell me before I call?**

In Anthropic's Small Business plugin, the lead-triage skill tells Claude to cap engagement signals at 30 days, which keeps stale activity from inflating scores. When all of a lead's signals are older than 30 days, as in your case, the engagement score is 0. The talking point for that lead then carries this note, with the date of the last signal filled in:

```
"Engagement signals are stale (last: [date]) — approach as cold outreach."
```

The zero score applies only if every signal falls outside the 30-day window.